An online furniture seller tested a Claude model on product listings and got one overall score. It was lower than he hoped, and it told him nothing about which listings were going wrong.

Breaking an eval's score down by kind of input shows where the misses fall. An eval is a set of inputs with expected answers. In Claude Academy's fictional Meridian example, the 50 cases are 30 typical reports, 10 covering several projects at once, and 10 with no risk section. In the August 2026 run, Claude Haiku 4.5 scored 90% on typical reports, 100% on multi-project reports, and 50% on missing-risk reports, for 84% overall. Those figures belong to that task and prompt, and results will differ on newer models.

The seller can group his own cases likewise, such as ordinary listings, bundles, and listings without dimensions, and score each group.